The endpoint `/v1/messages/count_tokens` counts a request's tokens before the request is sent to Claude. This Python SDK example counts a short message for Claude Opus 5.6, and the response holds an `input_tokens` estimate:

```python
import anthropic

client = anthropic.Anthropic()

response = client.messages.count_tokens(
    model="claude-opus-5-6",
    messages=[{"role": "user", "content": "Explain how tides work."}],
)

print(response.json())
```

Token counting's data handling statuses on Claude Platform apply to this endpoint. It is eligible for HIPAA readiness, and it is eligible for zero data retention with restrictions that apply to Covered Models.